**Runbook: restricting an existing agent to listed helpers**

Use this procedure for a Claude Managed Agents agent (beta, header `managed-agents-2026-04-01`) whose `multiagent` block has the `multiagent_20261001` type. Amazon Bedrock does not support that type.

**1. Know the starting state.** Inline agents are unsaved agents defined when work is handed out. They are on by default in two places. `subagents.inline_agents` lets the agent define one as it delegates. `workflows.inline_agents` lets a dynamic workflow (a background program that runs many agents) define them, writing a system prompt for each. Listing subagents does not switch either setting off.

**2. Fill each list separately.** `subagents.predefined_agents` and `workflows.predefined_agents` both begin empty, and adding an agent to one leaves the other unchanged. Entries follow the same rules in both.

**3. Decide on versions before sending.** An entry with an ID and no `version` is pinned to the referenced agent's latest version when the listing agent is created, and again whenever an update sends the list. Name a `version` to keep a particular one.

**4. Set the restriction.**

```json
{
  "multiagent": {
    "type": "multiagent_20261001",
    "subagents": {
      "type": "enabled",
      "inline_agents": { "type": "disabled" },
      "predefined_agents": ["agent_01J8XkN5uT3vHpLqRfWdY2", { "type": "self" }]
    },
    "workflows": {
      "type": "enabled",
      "inline_agents": { "type": "disabled" },
      "predefined_agents": [
        { "type": "agent", "id": "agent_01Lm4cV8yQ2tNs7XbKdR5h", "version": 2 }
      ]
    }
  }
}
```

Here the agent may delegate to one listed agent and to copies of itself, and workflows may use version 2 of a second agent. Disabling inline agents under only one setting is also valid.

**5. Check the end state.** Any setting with inline agents off needs at least one listed agent, or the request returns a 400 error. For an update, the server evaluates the settings as they stand once the update is applied.